Two grant reviewers at neighboring desks compared notes and found that one could pick a Claude model that the other could not, and that their allowances differed too. In Claude for Government, the setting that governs both things is the **Seat tier**, shown on each person's **Account** tab.

A seat tier determines how much Claude usage a person gets and which Claude models that person is allowed to use. The amount of usage appears on the **Usage** tab. The reviewer with less access can check the tier listed on her Account tab, but she cannot edit it there, since the tab is read-only. If the tier looks wrong for her work, she asks her organization's owner.